`Anthropic5xxException` is the Claude C# SDK's group class for every 5xx status, such as 500, 504, and 529. Its counterpart for every 4xx status is `Anthropic4xxException`, and `AnthropicApiException` spans every error response. All three sit in `Anthropic.Exceptions`. For 402 or another status that lacks its own class, catch the 4xx class and compare `StatusCode`. `SendAsync` is a stand-in for your request code.

```csharp
try { await SendAsync(); }
catch (Anthropic5xxException) { /* 500, 504, 529 */ }
catch (Anthropic4xxException e) { Console.WriteLine(e.StatusCode); }
```